`Failed to start OAuth callback server` is an authentication error in Claude Code. Two messages about the browser sign-in are classed the same way. `Couldn't start the local listener that receives the browser sign-in. Try again.` reports that the listener did not start, and `The browser can't return the sign-in to Claude Code automatically` reports that the browser cannot pass the sign-in back by itself.